**An empty finish time is not a bug**

A data engineer logs how long each bulk product-description job takes. His code reads the finish time straight from the response he gets on submitting the job to Claude, and it crashes on a null.

In the Claude API's Message Batches API, the `MessageBatch` object has an `ended_at` field that is either an RFC 3339 datetime string or null. It is specified only once processing ends, so null is expected while the batch is still running. Processing ends when every request in the batch has reached one of four outcomes: succeeded, errored, canceled or expired. A filled `ended_at` therefore marks completion, not success. His code should accept null and compute the duration from `created_at`, the creation time, only when `ended_at` holds a value.